**Elapsed-time clock in a Claude agent loop**

An elapsed-time clock is a short piece of text, such as "elapsed 12s / 60s", that an application appends to the end of the newest user message before each Claude API request. It exists because a Claude model has no clock of its own and cannot innately tell one second from ten minutes. The Claude Cookbook's Latency Optimization guide, which adds such a clock to its Opus 5.5 baseline agent, says the model paces its work to the limit and usually finishes well before it. A timeout in code covers the cases where the clock is not respected.